Linux users who wanted chat, Claude Cowork, and Claude Code together in a single application got that option on June 30, 2026. On that date Anthropic announced a beta of its desktop app for Ubuntu and Debian that combines all three. The app is Claude Desktop, which also runs on macOS and Windows, and its Linux version was labeled a beta at launch.